An SRE named Leila logs what her incident agent asks its tools to do, but the log fills with JSON fragments. Her agent uses the Python Claude Agent SDK with `include_partial_messages=True`, where tool input arrives in pieces that she has to join herself.

She resets a buffer and records the tool name when a `tool_use` block starts, appends each `partial_json` chunk, then uses the result and clears the current tool when the block stops:

```python
# before the loop: current_tool = None; tool_input = ""
event = message.event
event_type = event.get("type")
if event_type == "content_block_start":
    content_block = event.get("content_block", {})
    if content_block.get("type") == "tool_use":
        current_tool = content_block.get("name")
        tool_input = ""
elif event_type == "content_block_delta":
    delta = event.get("delta", {})
    if delta.get("type") == "input_json_delta":
        tool_input += delta.get("partial_json", "")
elif event_type == "content_block_stop":
    if current_tool:
        print(f"Tool {current_tool} called with: {tool_input}")
        current_tool = None
```

TypeScript reads the chunk as `event.delta.partial_json`. If `message_stop` arrives with the tool block still open, the input is incomplete.